**Reference: request habits that Claude Opus 5.6 ends, sorted by habit**

Migration notes are usually grouped by model. This page groups them by what Messages API code does, then names the starting models affected. The list covers headline changes only.

**Turning thinking off.** Code written for Claude Opus 5 or Claude Sonnet 5 can no longer disable thinking on Claude Opus 5.6. For code from Claude Opus 4.6, 4.5 or 4.1 the change is that thinking is always on.

**Forcing a tool call.** Neither Opus 5 code nor Sonnet 5 code can keep a forced call after the move.

**Relying on default effort.** Claude Opus 5.6 defaults to a lower effort than Opus 5, Sonnet 5 and Claude Sonnet 5.5. Lowering the effort level is how you get less thinking.

**Sending thinking budgets or sampling parameters.** Claude Opus 5.6 rejects both, which matters when you arrive from Opus 4.6, 4.5 or 4.1. The sampling parameters are `temperature`, `top_p` and `top_k`.

**Prefilling.** A prefill is an assistant turn placed at the end of `messages`. Claude Opus 5.6 rejects it, a change for code from Opus 4.5 and Opus 4.1.

**Using `between_tools`.** Claude Opus 5.6 refuses this thinking type, which affects Sonnet 5.5 code. The Sonnet 5.5 move also introduces a data retention requirement.

**Reusing old cost figures.** Claude Opus 5.6 is cheaper per token than Opus 5, 4.6, 4.5 and 4.1, although for the last three the same text can take more tokens. Its input and output prices are higher than those of Sonnet 5 and Sonnet 5.5.